Bootcamp student Omar can launch `npx -y @playwright/mcp@latest` in his terminal without trouble, but Claude Code fails to connect to the same program as a stdio MCP server (a tool server run as a local process). Running `claude mcp get playwright` shows a command that isn't the one he typed.

The likely cause is a missing `--` separator, which belongs before the server command in `claude mcp add`. He removes the server with `claude mcp remove playwright` and adds it again with `--` directly ahead of `npx -y @playwright/mcp@latest`. Had he written `.mcp.json` by hand, he would check its syntax and location.

Before Claude Code v2.1.285, `claude mcp get` printed no `Command` line for a stdio entry saved without a `type` field, such as a hand-written `.mcp.json` entry. On those versions, `claude mcp list` prints the command line either way.